The Inductive Bio MCP server for Claude gives users access to the company's models for two physicochemical properties: LogD (lipophilicity) and pKa (acid/base ionization). Inductive Bio's full suite of ADMET models, covering absorption, distribution, metabolism, excretion, and toxicity, has a separate access route. Users who want it are directed to reach out to the company at https://www.inductive.bio/book-a-demo.